**Q: My company was told we have a private offer for Claude Platform on AWS. I'm doing the signup. How do I find it, and who can tell me the terms?**

The signup flow finds it for you. When you sign up on the **Claude Platform on AWS** service page in the AWS Console, the console looks up any private offer associated with your account and prompts you to accept it in AWS Marketplace.

For the terms of the offer, contact your Anthropic account representative. Accept it before you start generating usage, because discounts cannot be applied retroactively to usage incurred before acceptance.